A contributor adapting Anthropic's k12-teacher-skills repository assumes that an entry named for misconceptions will be formatted as a table automatically, and is unsure how practice problems are stored.

The math `lesson.json` mapping of the `k12-lesson-plan-creation` skill has no special-case rendering by key name. `shared.vocabulary`, `shared.misconceptions` and `shared.look_fors` are therefore each registered as the block to be rendered: a `table` for misconceptions, a `list` for look-fors.

Each practice problem gets its own key, `shared.p1`..`pN`, shaped as `{student: <prompt text>}`. Optional additions are `{teacher: <what to watch for on this item>}` and `stimulus: [blocks]`, such as a `data_table` or `number_line`. `shared.exit_ticket` holds a `student` prompt and a `teacher` collection note, and its prompt must be a fresh item, never a duplicate of a practice problem.